**Should my automation treat a `ConflictException` as fatal when it attaches storage to an EFS customer's Bedrock project? Right now it aborts and pages me.**

Make it a retry instead. When a platform saves an end customer's bucket and KMS key on their Amazon Bedrock project for Enterprise Frontier Safeguards (EFS), a `ConflictException` from AWS points to timing: Anthropic's approval hasn't reached AWS yet. The fix is to wait a few minutes and run `aws bedrock put-project-data-retention-storage` again. A pause and retry around that one call handles the case without waking you up. After the storage is saved, your automation can move on to enrolling the project with `aws bedrock put-trusted-access-program-project-enrollment` and `--opt-in enabled`.